An auditor with eval results in hand can begin a close inspection at the items where the clearly weaker system beat the clearly stronger one. A real inversion of capability is the less likely explanation; far more often the cause is a bug in the task or grader, for example a leaked hint, an ambiguous label or a match that is too rigid. Anthropic's eval-audit-and-sweep skill lists this technique in its Phase 1 audit checklist (`references/audit.md`, cwc-workshops repository) as "Inverted items as a smoke test."